**Q: My Claude Code status line prints `cost.total_cost_usd`. I've been treating it as exactly what I'll be charged, but the numbers don't line up. Also, it went back to zero partway through my day. Is it broken?**

It's working as designed. `cost.total_cost_usd`, one of the JSON fields Claude Code sends to a status line script, is an estimate of the session's cost in US dollars. Claude Code computes it client-side at list price, unless a `modelPricing` table is in effect, so it may differ from your actual bill.

The drop to zero has a simple likely cause: the value resets to $0 when `/clear` starts a new session. It measures the current session, so it won't give you a running total across cleared sessions.